A computational biologist at a biotech company looks at two disappointing plots of chromatin data. In one dataset the clusters are poorly separated, and in another the cells group by sample instead of by cell type. The troubleshooting table in the PeakVI reference, from the scvi-tools skill in Anthropic's bio-research plugin, lists a cause and remedy for each.

Poor clustering, the table says, comes from too few informative peaks, and the remedy is to use variable peaks:

```python
from sklearn.feature_selection import VarianceThreshold

selector = VarianceThreshold(threshold=0.05)
selector.fit(adata.X)
adata = adata[:, selector.get_support()].copy()
```

When batch dominates the result, the table attributes it to strong technical effects and advises making sure `batch_key` is set. That argument names the batch annotation column and is passed when the data is set up for PeakVI:

```python
scvi.model.PEAKVI.setup_anndata(
    adata,
    batch_key="batch"
)
```